Skimming is fine for a video that covers known ground, and anyone who has completed AI Fluency: Framework and Foundations will recognize this one. Skipping the exercise beside it is not advised: it is new material written for creative practice, and the lessons that follow depend directly on it. This guidance applies to "The 4D Framework", a lesson in the Claude Academy course AI Fluency for Creative Work.